`event`, `event_ts` and `payload` are the three top-level fields of a Zoom webhook event, a JSON object, as shown in the webhooks reference of the Zoom plugin (a partner-built Claude plugin in anthropics/knowledge-work-plugins). The `event` field holds the event name, and `event_ts` holds a number. The reference's sample:

```json
{
  "event": "meeting.started",
  "event_ts": 1234567890,
  "payload": {
    "account_id": "account_id",
    "object": {
      "id": "meeting_id",
      "topic": "Meeting Topic",
      "host_id": "host_user_id",
      "start_time": "2024-01-15T10:00:00Z"
    }
  }
}
```